Managed Agents supports adaptive thinking on three platforms: the Claude API, Claude Platform on AWS, and Claude Models on Google Cloud (Anthropic managed). The feature, which lets Claude determine per request whether to think and for how long, is always on there. On each of the three platforms, the models listed for Managed Agents are the same models listed for that platform's Messages API.